Help desk coverage, champions and FAQs form a support plan, while the skills people need and the way to deliver them form a training plan. Add a communication plan (who, what, when, how) and a timeline marked with milestones, and the result is the Plan stage. It comes second, after Assess, in the change management framework of the `/change-request` skill in Anthropic's Operations plugin.